**`anthropic.session.turn` as tool span parent (no async tools)**

In Managed Agents without async tools, `anthropic.session.turn` is the parent of each tool span that the Claude API emits, specifically the span for the turn in which the tool runs. A turn is the agent's work on a session thread for one trigger. When a tool use has to wait for a `user.tool_confirmation` event, its OpenTelemetry span goes under the turn that the confirmation starts.